**What guided summarization offers readers of legal documents**

Guided summarization, in which the prompt gives Claude an explicit framework of categories to cover, makes a legal summary easier to work with. The Claude Cookbook guide "Summarization with Claude" (August 2024) reports two benefits after running it with `claude-sonnet-5-5` on a sublease agreement. The most relevant parts of the document become easier to parse out, and the implications of specific line items and important clauses become easier to understand. In that run, items such as holdover rent at twice the monthly rate and a jury trial waiver appeared together under Notable Clauses.